`builtinBrowserAllowedDomains`, a string array supported in Claude Desktop on 3P (third-party deployments) since 2.2553.0, names the sites Claude may open, read, and act on in the app's built-in browser when `builtinBrowserDefaultDomainPolicy` is `block`. Users can still view sites that are not listed. A listing does not override a block from `builtinBrowserBlockedDomains` or from Anthropic's site safety list. Where that safety list merely asks for confirmation, Claude works with a listed site and skips asking each time.

```json
{
  "builtinBrowserDefaultDomainPolicy": "block",
  "builtinBrowserAllowedDomains": ["example.com"]
}
```